**My onboarding job retried and the second credential create came back 409. What counts as a duplicate?**

The credential's key does. Each credential in a Claude Managed Agents (beta) vault has one: `mcp_server_url` for MCP credentials and `secret_name` for environment variable credentials. That value must be unique among the active credentials in the same vault, and a create that repeats it returns a 409. If your first attempt succeeded, the retry collided with the credential it had already made.

When searching your code for the field, the spelling depends on the SDK. The server URL is `mcpServerUrl` in Java, `mcpServerURL` in PHP, `McpServerUrl` in C#, and `MCPServerURL` in Go. The variable name is `secretName` in Java and PHP, and `SecretName` in C# and Go.